# Generating the final answer in a re-ranked RAG pipeline

Retrieval augmented generation (RAG) gives Claude passages from your own knowledge base so that it can answer domain-specific questions. The Claude Cookbook guide "Retrieval augmented generation" (published July 2, 2024) builds such a system in Python in three levels. Level 3 searches a summary-indexed vector database, has Claude re-rank the candidates, and then writes an answer with this function, which uses the `anthropic` Python library:

```python
def answer_query_advanced(query: str, db: SummaryIndexedVectorDB):
    documents, context = retrieve_advanced(query, db)
    prompt = f"""
    You have been tasked with helping us to answer the following query:
    <query>
    {query}
    </query>
    You have access to the following documents which are meant to provide context as you answer the query:
    <documents>
    {context}
    </documents>
    Please remain faithful to the underlying context, and only deviate from it if you are 100% sure that you know the answer already.
    Answer the question now, and avoid providing preamble such as 'Here is the answer', etc
    """
    response = client.messages.create(
        model="claude-haiku-5-5",
        max_tokens=2500,
        messages=[{"role": "user", "content": prompt}],
    )
    return get_text(response)
```

The first line does the retrieval. `retrieve_advanced` returns the re-ranked documents and a context string built from them, and the context string is what goes into the prompt.

XML tags separate the two inputs. The question sits inside `<query>` and the retrieved text inside `<documents>`, which the prompt presents as context for answering.

Two instructions follow the documents. One asks Claude to stay faithful to the context and to depart from it only when it is 100% sure that it already knows the answer. The other asks for the answer straight away, without an opener like 'Here is the answer'.

Everything travels in one user message to `claude-haiku-5-5`, with the output limited by `max_tokens=2500`. The function returns `get_text(response)`, using the guide's helper for reading the text of a reply.